**Should I just measure every suspected thinking break first and then sort by size?**

Classify first. On Claude API models with preserved thinking (Claude Mythos 5.1, for instance), editing content already sent invalidates the thinking blocks after the edit, and each cause gets a severity tier before you plan the work:

- Tier 0, Fine: not an edit
- Tier 1, Accidental
- Tier 2, Fixable
- Tier 3, Recurring
- Tier 4, Stop

Tiers 0-2 are one-time matters: apply the fix once and the harness stops breaking. Tiers 3-4 cost you again in every conversation that reaches them, which makes them the causes to measure before deciding. A tier describes the cause rather than a single conversation, so rank by tier, then by reasoning lost within each tier.